`sessions.events.list(session.id)` supplies the full event history from which the Claude Managed Agents (beta) reference custom tool loop in TypeScript rebuilds its state on every reconnect. Before listing, the loop empties `seen` (processed event IDs), `calls` (tool call events) and `states` (each call's decision or closed mark). It then passes every past event through its `track` handler, so nothing relies on what an earlier stream delivered.

```typescript
seen.clear();
calls.clear();
states.clear();
done = false;
for await (const event of sessions.events.list(session.id)) track(event);
```